**Signing in to a gateway or Bedrock with the organization's own identity provider (Claude Desktop)**

An organization that wants Claude Desktop users to authenticate with its OpenID Connect identity provider, and to present that token as the Bearer credential for inference, gained the option on 2026-09-22 in release v2.7032.0. It covered two providers, gateway and Bedrock. On Bedrock, a proxy that validates tokens receives the credential, and its address in `inferenceBedrockBaseUrl` is mandatory for this setup. The identity provider's details go in `inferenceIdpOidc` and the sign-in flow in `inferenceIdpAuthFlow`. The whole arrangement is selected by setting `inferenceCredentialKind` to `external-idp`.